**Why Claude Code uses an API key despite a subscription login**

Being logged in with a Claude Pro, Max, Ultra, Team, or Enterprise subscription does not guarantee that Claude Code uses it. An API key in the environment replaces the subscription: unconditionally for non-interactive runs started with `-p`, and after a one-time approval prompt in interactive sessions. The key travels in the `X-Api-Key` header and comes from the environment variable `ANTHROPIC_API_KEY`. Clearing that variable puts Claude Code back on the subscription:

```bash
unset ANTHROPIC_API_KEY
claude
```